**Recall in the Claude Cookbook RAG guide**

Recall measures the completeness of retrieval in the Claude Cookbook's retrieval augmented generation (RAG) guide. It is the share of all correct chunks that the system retrieved, computed as |Retrieved ∩ Correct| / |Correct|. Low recall suggests that important chunks are being missed. The metric is crucial for making sure the large language model (LLM) has all the information it needs. In the guide's Python code, `retrieved_links` holds the links of the retrieved chunks and `correct_links` is the set of expected links:

```python
true_positives = len(set(retrieved_links) & correct_links)
recall = true_positives / len(correct_links) if correct_links else 0
```